An unattended run of a Claude Managed Agents (beta) agent can still have tool calls that pause for approval if the agent uses the `auto` permission policy (Java SDK 2.63.0+). The loop that streams session events has to respond even though no person is following along. Approving everything with a blanket `allow` is never the right approach. With no one watching, the loop should reply `deny` to the paused call.